**Q: Where in the Common Room contact-research skill can I read more on what the fields mean and how the Spark personas work?**

Look at `references/contact-signals-guide.md`, the reference file listed by the contact-research skill of the partner-built Common Room plugin in the `anthropics/knowledge-work-plugins` repository. It holds three things: full field descriptions, a Spark persona guide and conversation starter principles. Spark is Common Room's research on a contact, and it assigns a persona of Champion, Economic Buyer, Technical Evaluator, End User or Gatekeeper. Conversation starters are the 2–3 signal-backed openers that close the contact profile Claude writes.